**Can I write to Claude's prompt cache without generating a reply? I assumed every Messages API call has to produce at least one token.**

It doesn't have to. Set `max_tokens: 0`, which is how cache pre-warming works. The Claude API reads your prompt into the model, writes the cache at any `cache_control` breakpoint, and returns immediately without generating output.

The response has an empty `content` array and a `stop_reason` of `"max_tokens"`, as in these fields:

```json
"content": [],
"stop_reason": "max_tokens"
```

Both values are the expected result of a pre-warm call, so don't treat them as a failure. The `usage` block is fully populated, which lets you see the cache write counts for the request.